**Worked example: reviewing a shared deck with Claude for PowerPoint**

A colleague sends Priya a presentation shortly before a meeting. She did not write it and wants to arrive knowing what it claims. Reviewing a deck before a meeting is one of the typical uses of the Claude for PowerPoint add-in, alongside building a board deck from scratch, adding a section to a client deliverable and converting a text-heavy draft into something visual.

**First, the overall argument.** Priya asks Claude to summarize the presentation. Claude for PowerPoint can read an entire existing deck, so it goes through all of the slides and reports the argument that the deck is making, slide by slide. She now sees how the case develops from the opening to the close.

**Next, a question about one slide.** A figure on slide 7 catches her attention, and she asks:

> What data sources are cited on slide 7?

Claude searches the content and gives her a direct answer.

**Then, a question about the whole deck.** She wants to know whether a topic comes up anywhere, so she asks:

> Does this deck address regulatory risk?

Claude again searches the presentation and answers directly.

The two kinds of request serve different purposes. The slide-by-slide summary gives Priya the structure of the argument. The targeted questions, which can point at one slide or at the full presentation, settle specific points that she expects to raise. At no stage did she ask Claude to create or edit a slide; the add-in was useful here purely as a reader.